**Q: I finally got the brief to cover our jurisdictions in our memo format. How do I keep that, and get my teammates producing the same thing?**

Save it as your own skill in Claude Cowork. After telling Claude your rules for the task, such as jurisdictions and memo format, send:

```
Make what we've done in this task so far into a skill called /applicability-brief.
```

Review the skill, and save it if Claude hasn't already. From then on `/applicability-brief` runs with your standards. You can share the skill with teammates, so product, privacy and compliance all read the same brief and the action table follows the same structure for every new rule.